**Is it true that most Claude Code users at Cox Communications aren't engineers? If so, how did the company keep that under control?**

Yes. Anthropic's June 29, 2026 case study says that after Cox opened Claude Code to its broader workforce, adoption grew to roughly 2,500 people, and more than half of them held non-technical roles. These employees built their own agents, apart from the enterprise systems Cox developed with Accenture. The marketing team, for example, used Claude Code to fill gaps those systems left.

The case study calls this citizen development. To stop it from turning into shadow IT, Cox governed the work with guardrails and kept usage and spend openly visible.